**Troubleshooting: a follow-up session re-reads everything despite Claude's memory tool**

**Symptom.** An agent built on the Claude API memory tool (`memory_20250818`) saved notes to `/memories` in one session, yet the next session reads all the original documents again.

**Step 1: see what the agent did with memory.** Memory calls appear in assistant messages as `tool_use` blocks whose `name` is `"memory"`. Each block's `input` carries a `command`, such as `view`, `create` or `str_replace`, and a `path`, such as `/memories`. Filter on those blocks to list the commands and paths used. Expect a `view` of `/memories` at the start: the system prompt that `memory_20250818` auto-injects makes that the default first move, and it is how the agent finds earlier notes.

**Step 2: check whether both sessions share storage.** In the Python notebook of the Claude Cookbook context engineering tutorial (March 20, 2026), notes live behind the notebook's `MemoryToolHandler` helper. Constructing a new one gives an empty `/memories`, leaving the agent nothing to draw on except the documents themselves. Pass the earlier session's instance to the follow-up, here through the notebook's `run_research_session` helper, with `S1_TASK` and `S2_TASK` holding the two task prompts:

```python
memory = MemoryToolHandler()
memory_s1 = run_research_session(
    S1_TASK, memory_handler=memory, max_turns=15, label="memory/s1"
)
memory_s2 = run_research_session(
    S2_TASK, memory_handler=memory, max_turns=12, label="memory/s2-with"
)
```

**Step 3: read the notes yourself.** If the agent opens the notes and still returns to the documents, examine what was saved. Comprehensive notes let a later session skip documents already covered. Thin or badly organized notes push it back to re-reading them, because the memory tool is only as useful as the agent's choices about what to record.